A freelance web designer signs in to Claude Code with his Claude subscription. He notices that after a half-hour lunch his chat picks up quickly, and he wonders whether every request that Claude Code makes survives a break like that.

Only some do. The prompt cache holds already-processed context for a time to live (TTL) of five minutes or one hour. Unless he chooses a TTL himself, Claude Code asks for the hour only on a Claude subscription, and only within the plan's included usage. Under those conditions the main conversation gets one hour, as does a small set of helper requests that Anthropic controls server-side. All other requests, including subagents and compaction, get five minutes.

So his own turns still read from the cache after a thirty-minute gap, while cached content from a subagent's requests has expired by then.